**I've been building against the Claude API for a while and I'm now adding the organization cost report. Which order-by values does it define?**

There are three. The beta organization analytics cost endpoint, `GET /v1/organizations/analytics/cost`, has a type named `BetaAnalyticsCostOrderBy`, defined as follows:

```
BetaAnalyticsCostOrderBy = "amount" or "list_amount" or "time"
```

A value of this type is exactly one of the strings `"amount"`, `"list_amount"` or `"time"`. All three are lowercase, and `"list_amount"` is written with an underscore. The type belongs to the beta endpoint named "Get Cost By Dimension," which returns cost in USD for a date range, broken out by dimension.